The Warp team recommends making feedback to agents effortless to give. In practice this means capturing it where people already work, such as comments made directly on a PR or issue, and doing so automatically, with no extra submission step. Warp founder Zach Lloyd says, "Low friction is what keeps signal flowing," and adds: "If you make it too hard you're not going to get the feedback and you're not going to be able to improve the skill."